**Q: Our department already has a written delegation-of-authority policy. I'm guessing I can hand that to the employment-legal plugin during setup and not retype it?**

Yes, and that document is exactly what the interview asks for. After you give your practice setting, the cold-start-interview skill in Anthropic's claude-for-legal employment-legal plugin has Claude say: "If your team has a shared escalation matrix or delegation-of-authority policy set at the team or department level, that's the one I want — paste it or link it."

The shared document becomes the baseline for escalation. Any personal overrides, meaning places where your own arrangement differs from the team's, are handled in a separate question.